**I'm new to Zoom chatbots. If my card has a field for a date or a number, I can assume the value is fine when it reaches my server, right?**

No, check it yourself. The team-chat skill in the partner-built Zoom plugin, a Claude plugin in the GitHub repository anthropics/knowledge-work-plugins, names two pitfalls for form submissions with the Zoom Chatbot API. The first covers your case directly: "Always validate types (dates, numbers) server-side." The second concerns text that users enter: "Treat submitted text as untrusted input." When the `chat_message.submit` webhook delivers a form submission, your server should confirm that a date is really a date and a number really a number, and it should handle any submitted text as untrusted.